Setting up group access in Claude Enterprise involves two places. Who belongs to a group is determined by the identity provider, because membership syncs from there in organizations that use the SCIM sync. The groups themselves, and the choice of which role (permission set) each one carries, are handled inside Claude Enterprise, in the area called Organization settings.